**`inference_geo`, `service_tier` and `speed` in the Claude Messages API**

`inference_geo`, `service_tier` and `speed` are three fields of the `usage` object in a Claude Messages API response (`POST /v1/messages`). They appear alongside the token counts but are not counts themselves. In the example response from `claude-opus-5-5`, each holds a string: `inference_geo` is `"global"`, `service_tier` is `"standard"`, and `speed` is `"standard"`.

```json
"usage": {
  "inference_geo": "global",
  "service_tier": "standard",
  "speed": "standard"
}
```

Only these three keys of `usage` are shown in the excerpt.